**So I just append `offline_access` to my scopes and Sign in with Claude gives me a refresh token, right? Will users notice anything?**

The scope is one of two changes. You also turn on **Offline access** on your app's **Permissions** tab. Then add `offline_access` to `scope` in the authorization request, the first step of the flow, for example:

```python
"scope": "openid email offline_access",
```

Users will see a difference: the approval page asks them to let your app keep this access without signing in again. The token response then adds a `refresh_token`, which your app can use to get a new ID token without sending the user back to Claude. This sign-in feature is in beta, so parameters and behavior can change.